# Timeline of one test session in the Cloudflare Containers demo

This sequence follows a session through the Cloudflare Containers demo in anthropics/claude-quickstarts, once it is deployed and `ALLOW_ENVIRONMENT_KEY_IN_SANDBOX = "true"` is set in `wrangler.toml`.

**Step 1: the session is created.** From the `cloudflare-containers` directory, `jq` pulls the IDs out of `claude-lock.json`, where each resource is keyed by the file that declares it:

```sh
lock=../webhook-demo/claude-lock.json
agent=$(jq -r '.resources["./agents/webhook-demo.md"].id' "$lock")
environment=$(jq -r '.resources["./environments/webhook-demo.yaml"].id' "$lock")
ant beta:sessions create --agent "$agent" --environment-id "$environment" \
  --initial-event '{type: user.message, content: [{type: text, text: "Which tools do you have? Try each one."}]}'
npx wrangler tail
```

**Step 2: the webhook arrives.** Anthropic delivers `session.status_run_started` to the Cloudflare Worker in `src/index.ts`. The Worker takes POST requests only, caps the body at 1 MiB, and checks the signature with `client.beta.webhooks.unwrap()`.

**Step 3: repeats are filtered.** The Worker deduplicates on the event ID in the isolate's memory, keeping "handled" and "in flight" apart. A retry may land on another isolate, so this is best effort, and nothing depends on it: claiming a work item is atomic on the server, and a session's container is get-or-create.

**Step 4: the queue is drained.** The Worker polls and acks until the self-hosted environment's queue is empty, handling 25 items at most. It skips work items whose environment or ID shape is wrong. `wrangler tail` shows `[webhook] polled work=...`.

**Step 5: a container starts.** Each claimed session gets its own, and the container's JSON log follows in the tail. Its entrypoint, `ant beta:worker run`, serves `bash`, `read`, `write`, `edit`, `glob` and `grep` while heartbeating the work-item lease.

**Step 6: the CLI exits,** 60 seconds after the session idles.